Amara maintains a Linux app for remote music lessons built on Zoom's video tools. When a student's connection drops and returns, or a teacher swaps microphones, the app's list of who is present and what is playing goes wrong.

Three rules in the Zoom plugin's Video SDK Linux preflight runbook, from Anthropic's knowledge-work-plugins repository, cover this area. They appear under "Confirm Event/State Handling":

- Keep participant state keyed by user/session IDs.
- Reconcile subscribe/unsubscribe transitions for video, audio and share streams.
- Treat reconnect and device-change events as first-class state transitions.

The dropped connection in Amara's app is a reconnect event, and the swapped microphone is a device-change event. The third rule gives both full standing as state transitions in a Zoom Video SDK app. She also checks that her participant records use IDs as keys and that all three stream types are reconciled.